**Financial Datasets: a stock market data plugin for Claude**

Financial Datasets is a plugin in the Claude marketplace, listed at claude.com/marketplace/plugins/financial-datasets under the tagline "Access stock market data." The listing has an "Add to Claude" link for adding the plugin to Claude.

The listing says that the plugin gives Claude access to structured, real-time stock market data for 27,000+ U.S. tickers. A ticker is the short symbol under which a security trades. The count includes active tickers and also delisted ones, meaning those that have been removed from their exchange.

The plugin's stated purpose is research on companies and markets. Its listing names these kinds of material:

- prices, both real-time and historical
- primary-source SEC filings, the documents submitted to the U.S. Securities and Exchange Commission
- financial statements and metrics
- earnings
- operating KPIs (key performance indicators)
- news
- insider and institutional ownership
- index fund holdings
- interest rates
- stock screening

Financial Datasets presents its functions as named tools, and each of the listed names begins with `get_`. Five of them concern a company's basic information, the market and the wider economy: `get_company_facts`, `get_stock_price`, `get_news`, `get_interest_rates` and `get_macro_data`. Going by the names, `get_company_facts` and `get_stock_price` relate to an individual company and its shares, while `get_interest_rates` and `get_macro_data` relate to economic conditions. "Macro" is the usual shorthand for macroeconomic, which describes the economy as a whole. The remaining name, `get_news`, matches the news item in the list above.